**Q: I've run the tools Claude asked for through the Claude API. I assume I just add the outputs to `messages` and call again?**

The outputs are only half of it. Append two messages before the next API call, in this order: first Claude's own reply with the `assistant` role, then your results with the `user` role. In Python:

```python
messages.append({"role": "assistant", "content": response.content})
messages.append({"role": "user", "content": tool_results})
```

`response` is the reply that stopped with `tool_use`. `tool_results` is the list of all `tool_result` blocks from that turn, each shaped like `{"type": "tool_result", "tool_use_id": block.id, "content": result}`, where `block` is the `tool_use` block being answered. All of them go into that one user message. Then loop again so Claude can read the results and answer.